**Keeping Claude from finishing with work left over**

If you want Claude Code to get a second opinion on whether the work is really done before Claude ends its turn, an LLM can be asked that question at the moment of stopping. It receives the event's input JSON in place of `$ARGUMENTS` along with an instruction to check that every task is complete. This is set up as a hook of type `"prompt"` on the `Stop` event:

```json
{"hooks": {"Stop": [{"hooks": [{"type": "prompt", "prompt": "Evaluate if Claude should stop: $ARGUMENTS. Check if all tasks are complete."}]}]}}
```